Routine requests that run slowly or cost too much do not have to be moved to a different Claude model, and neither do hard questions that get shallow replies. A single model can be told to spend fewer tokens for a quicker, cheaper response, or more tokens for a deeper one. The setting that makes this trade is effort, and turning it down is a better first step than switching off thinking, Claude's reasoning before an answer.